The cell type maps that a pathologist's collaborator sent back look wrong: they don't resemble what she sees in the tumor under the microscope. She then learns that the annotated single-cell dataset used for the estimates came from a different organ. In Anthropic's bio-research plugin, the scvi-tools skill's guide to spatial deconvolution lists this problem as poor deconvolution and names the cause as a reference that doesn't match the spatial sample. Its solution is a tissue-matched reference.

The reference matters because of how DestVI works. DestVI estimates cell type proportions at each spot, and it is built from CondSCVI, a model trained on the single-cell reference. The collaborator should load a reference from the same tissue, with raw counts and cell type annotations, retrain CondSCVI as `sc_model`, and rebuild the spatial model:

```python
spatial_model = scvi.model.DestVI.from_rna_model(
    adata_spatial,
    sc_model
)
```